**Q: How does the comps-analysis skill make a finished spreadsheet understandable to someone who didn't build it?**

It relies on simple formulas and written explanation. The comps-analysis skill in Anthropic's financial-services repository, which teaches Claude to build comparable company analyses, states that "Transparency beats complexity," meaning formulas should be simple enough that everyone understands them. A second principle, "Document your choices," tells Claude to explain in a notes section which metrics were chosen and why. The skill's output checklist then verifies, before delivery, that the notes section documents sources and methodology. A reader should therefore find the reasons for the metric selection, the origin of the data and the method in those notes.